**Q: My understanding is that buying Claude from a reseller means a single contract and a single bill in our own currency. Have I got that right?**

That is correct. Partners in the reseller program of the Claude Partner Network sell Claude directly to their customers through one contract and one invoice, in their local currency. Anthropic lists this benefit under the name "simple invoicing." It follows from the reseller's role, which is to sell Claude and hold the commercial relationship with the customer. Anthropic also said the program would help businesses work through existing contracts with the authorized partners they already use. The program launched in Japan and Korea.